**Q: I'd expect the journal-entry-prep skill in Anthropic's finance plugin to follow ASC 606 on revenue. Correct?**

Correct. The journal-entry-prep skill, part of the Finance & Accounting plugin in Anthropic's knowledge-work-plugins repository on GitHub, says to follow the ASC 606 five-step framework for contracts with customers. Its considerations include identifying the distinct performance obligations in each contract and determining the transaction price, including variable consideration. That price is then allocated to the performance obligations, and revenue is recognized as or when those obligations are satisfied. The skill also says to maintain contract-level detail for audit support. It assists with the workflow but does not provide financial advice, and qualified financial professionals should review entries before posting.